**Q: SSH host admin here. Going from Claude Desktop v6.28899.2 to v6.28899.6: new SSH helper or not?**

No new helper. Claude Desktop v6.28899.2 (2026-11-19) and v6.28899.6 (2026-11-20) both used SSH helper version `e7672c0ae0f00f48e6a334d0647132f6490a5f6c`. The SSH host launcher contracts were also identical in the two releases: 1 for sessions and 2 for plugin commands.

The bundled Claude Code version did move. v6.28899.2 shipped with Claude Code 2.1.328, and v6.28899.6 shipped with 2.1.330. The later release also changed the Claude Code version that SSH hosts needed to 2.1.330, so administrators who installed Claude Code on hosts themselves had to add that version even though the helper stayed the same.